**Questions and answers on the lead-finder skill's Ideal Customer Profile**

The lead-finder skill belongs to Anthropic's Small Business plugin. Its Ideal Customer Profile is a description of the customers a business should seek more of.

*Is the customer with the most revenue the best one?*
Not necessarily, because the skill ranks by value, which also counts payment speed and how long a customer stays. Its guide gives a hypothetical pair: a USD 40,000 customer who takes 70 days to pay and left after a year is not better than a USD 22,000 customer who is in year four and pays in 12 days.

*Should the profile always mention industry?*
Only if the top and bottom quartiles, the highest and lowest quarters of customers by value, actually differ on it. When both are evenly spread across industries, Claude is to say that industry is not part of the profile rather than include it for completeness. A dimension that looks the same at both ends makes the search worse, however thorough it appears.

*How many criteria can a profile hold?*
Five at most. Every additional filter shrinks the result set geometrically; by the guide's account, five usually finds look-alikes and "eight finds nobody." Criteria that the owner can't act on, such as "companies with strong internal culture," are left out altogether.

*Does the method work without a CRM (customer relationship management system)?*
Yes. For an owner with about twenty customers and no CRM, it is done by hand: read all twenty, ask the owner which five they would clone, and work out what those five share.